**Q: I can already merge to our default branch, so I should be able to make the Claude Approvals check required too, right? The repo is private.**

Merge permission isn't enough for that step. Permission to merge into the default branch lets you add the policy file, `.claude/approvals.yml`, which turns on Claude Approvals, the GitHub check that reports who still has to approve a pull request. Requiring the **Claude Approvals** check is separate and needs admin access to the repository on GitHub.

Your repository being private adds a second condition: a private repository also needs a paid GitHub plan. If you aren't an admin, ask someone who is to require the check, and confirm the GitHub plan first.